**Content returning while every checkbox is clear**

Every Content capture checkbox can be clear while a Cowork cloud session still exports content to the OpenTelemetry collector. This can happen when the Clear button removed the collector settings and selection, the collector settings were saved again, no selection has been saved since, and the session began while a checkbox was selected. An explicit empty selection ends it, taking effect once the session has stopped running. On Team and Enterprise plans that show the checkboxes, click Save with none selected under Monitoring in Organization settings > Data and privacy.